**`Environment variable <name> contains null bytes`**

Claude Code prints `Environment variable <name> contains null bytes` when the value of an environment variable includes null bytes, the `\0` character. The `<name>` placeholder identifies the variable at fault. Recovery takes two steps in order: remove the null bytes from that variable's value, then restart Claude Code.